**Quick inventory question: which sorts of secrets will a vault in Claude Managed Agents accept?**

Three. A vault, the Managed Agents resource that holds credentials Anthropic manages for you, can store:

1. MCP OAuth credentials, which come with auto-refresh.
2. MCP static bearer tokens.
3. `environment_variable` credentials, which are substituted into outbound requests at egress.

The first two are the MCP forms, and the third covers secrets that go into outbound requests. Each secret is saved as an individual credential through `POST /v1/vaults/{vault_id}/credentials`, and the vault reaches a session through `vault_ids`. Claude Managed Agents is a beta, so raw HTTP calls to these endpoints carry the header `anthropic-beta: managed-agents-2026-04-01`.